**Computer use changes in Claude Code 2.1.332**

Computer use in Claude Code changed in three ways in version 2.1.332. During setup, the Screen Recording permission prompt can now restart Claude Code and resume the chat. The feature takes less context until Claude actually uses it. On macOS it was updated to newer safety rules, with the result that some actions are refused and typing can be slower.